**`ccr_agent_proxy_profile_unbound`**

`ccr_agent_proxy_profile_unbound` is an activity type in the Claude Compliance API feed (`GET /v1/compliance/activities`). It records that a Claude Code agent proxy profile, a named and reusable bundle of access policy, was unbound from a scope. Unbinding removes the profile's policy from Claude Code sessions in that scope. The activity carries `profile_id` for the profile, `scope_id` for the scope's identifier, and `scope_kind`, which is one of "organization", "environment", "account" or "agent". An excerpt:

```json
{
  "type": "ccr_agent_proxy_profile_unbound",
  "profile_id": "capp_01HX...",
  "scope_kind": "environment"
}
```